**Q: I'm browsing the Anthropic TypeScript SDK on GitHub and there's a `src/core` folder. I assumed it was private plumbing that isn't part of the public SDK. Is that right?**

No, the modules in that folder are public. In the Anthropic TypeScript SDK repository (`anthropics/anthropic-sdk-typescript`), the `src/core` directory holds public modules that implement SDK functionality not specific to any one API resource. A resource here means one particular area of the API that the SDK wraps. The name `core` therefore marks general-purpose SDK code that is not tied to a single such area. It does not mean that the code is private.